"Do I have to throw away my config files too?" asks the engineer at a seed and garden supply retailer, who is rebuilding Claude's breached route to an inventory server and would rather not retype everything.

For a compromised MCP tunnel in Claude Enterprise, the answer depends on the old tunnel's banner. If it said "This is a beta tunnel," the replacement needs new files. Otherwise, the engineer may keep the Helm values or, on Docker Compose, the `.env` file.

Kept files still describe the old tunnel, so they need the new tunnel's ID and domain. Timing matters here: the edit comes after an Owner has created the new tunnel and before the engineer installs the tunnel stack. The new install still uses new tokens and a new certificate authority (CA), whichever files it starts from.